**If my agent uses up its web search allowance, I'll get a 429 exception like with token limits, correct?**

You won't. In the Messages API, rate limits for server tools (tools the API runs for you, such as `web_search`, `web_fetch` and `code_execution`) are separate from model token limits, and exhausting them does not raise an API error. The request succeeds with HTTP 200, and `too_many_requests` appears as a tool-result error inside the response. In the Claude Cookbook's agentic search harness, which runs `claude-sonnet-5-5`, Claude usually retries in the sandbox when this happens. Code that only watches for exceptions will therefore miss the throttling, and you have to read the response content to see it.